**Q: People on my team keep mentioning MCP and I'm a bit lost. We're working through the Claude with Amazon Bedrock course anyway, so does it get into that?**

It does. MCP is short for Model Context Protocol, and Claude Academy's "Claude with Amazon Bedrock" course has a module with that name, placed after "Features of Claude". It begins with "Introducing MCP" and continues with MCP clients, project setup, defining tools with MCP, the server inspector and implementing a client.

The module then turns to resources and prompts, with lessons on defining resources, accessing resources, defining prompts and using prompts in the client. An MCP review lesson and a quiz on Model Context Protocol finish it.